**Handing Off an Inbound Demand in the litigation-legal Plugin**

Anthropic's claude-for-legal repository includes a litigation-legal plugin for in-house counsel, and its `demand-received` skill triages demand letters that the company receives. The last step of the skill's workflow, Step 7 (Hand off), decides where a triaged letter goes. The skill instructs Claude to route the letter based on its recommendation and the user's confirmation, along one of four paths.

The first path creates a matter, meaning a new entry in the portfolio of disputes that the plugin tracks. Claude is told to hand off to `/matter-intake` with fields already filled in: the counterparty, the type, `source: demand-letter` (inbound), and an initial theory framed defensively.

The second path answers the letter with an outbound demand. Here the handoff goes to `/demand-intake`, carrying the counterparty, context from the triage, and the desired outcome as the response.

The third path attaches the letter to a matter that already exists. The skill calls for two edits: the existing matter's `related_matters` field is updated in `_log.yaml`, the portfolio log, and an event is appended to that matter's `history.md`.

The fourth path treats the letter as standalone. It remains in the plugin's inbound folder, and the portfolio is not changed:

```
~/.claude/plugins/config/claude-for-legal/litigation-legal/inbound/
```

Two of the four paths therefore pass the work to another skill, one edits the records of an existing matter, and one leaves the portfolio as it was.